A team behind a code-migration service already runs sessions in Anthropic-run containers. They now want the commands to execute on their own hardware and wonder how much of the session code has to be rewritten.

Very little: Claude Managed Agents needs four steps for a self-hosted sandbox, and the last one looks the same as it does for cloud environments.

1. Create an environment with `config: {type: "self_hosted"}`. The result is an ID of the form `env_...`.
2. Generate an environment key in the Console, on that environment's page.
3. Run a worker, the process that polls for work and executes tools. Use either the SDK's `EnvironmentWorker.run()` or the CLI's `ant beta:worker poll`.
4. Have sessions reference `environment_id=env_...`, exactly as they would for a cloud environment.

For their existing session code, the change is pointing at the new environment's ID.